A textile designer is after a pattern of packed cells that begins in randomness yet settles into order, with a rule for coloring each cell. The closest match in the algorithmic-art skill, from Anthropic's anthropics/skills repository, is the example philosophy "Stochastic Crystallization". A philosophy here is a written aesthetic concept that Claude then expresses as p5.js code, and this one is summarized as "Random processes crystallizing into ordered structures."

The method is randomized circle packing or Voronoi tessellation. It starts with random points and lets them evolve through relaxation algorithms, with cells pushing apart until they reach equilibrium. Color is based on cell size, neighbor count, or distance from center. The example describes the resulting organic tiling as feeling both random and inevitable, and says every seed produces a unique result.